`client.join()` and `client.leaveMeeting()` are the calls that enter and exit a meeting in Component View, the embeddable UI option of the Zoom Meeting SDK for Web. The join call is awaited and takes an object with `sdkKey`, `signature`, `meetingNumber` and `userName`. The leave call is shown with no arguments. Both are listed as common tasks in the Zoom plugin's web reference in Anthropic's knowledge-work-plugins repository.

```javascript
await client.join({
  sdkKey: SDK_KEY,
  signature: signature,
  meetingNumber: meetingNumber,
  userName: 'User',
});

client.leaveMeeting();
```